A sole in-house lawyer at a growing retailer has a dispute outside her expertise and needs to find the right firm to handle it. She would also like ready-made AI instructions written by people who practice law.

Anthropic's article "Claude for the legal industry" groups the answers under expert networks and skills. TopCounsel, an MCP connector (a link between Claude and an outside system) from The L Suite's in-house counsel community, helps any in-house counsel find outside counsel for a specific matter, using The L Suite's proprietary dataset and ranking algorithm. The L Suite's other connector, Lloyd, is for The L Suite members and lets them connect Claude with the Braintrust member platform.

Her second wish is met by Lawve AI, a curated library of legal AI skills written by practicing lawyers, in-house counsel and legal technologists, searchable from inside Claude.